Billing for structured outputs on the Claude API can apply even when the result does not fit the schema. Structured outputs make Claude's response follow a JSON schema sent with the request, and in rare cases Claude isn't able to match it. Such a request might still be billed, so a mismatch should not be assumed to be free of charge.